**Q: We've been happy with `environment_variable` vault credentials for our weather API. We're now switching Claude Managed Agents to a self-hosted sandbox. Same approach?**

No, plan on a different pattern. In Claude Managed Agents (beta), a vault credential of type `environment_variable` is the usual way to let an agent call an API or CLI that is not an MCP server but needs a secret. The secret is substituted at egress, meaning as the request goes out.

Self-hosted sandboxes, where tools run in your own infrastructure, are one case where that credential type does not fit. There, expose the weather lookup to the agent as a custom tool. The agent requests the tool, your host code makes the API call with the key and sends the tool result back, and the secret stays on the host side.